**Advisor workflows for Wealthbox CRM in Claude**

Advisors who work in Wealthbox CRM may need to orchestrate onboarding data, track client service requests, keep records of recommendations and their suitability, prepare for client meetings, and identify which clients an external change affects. Workflows for these five tasks come together in one listing in the Claude marketplace on claude.com, the plugin named Wealthbox.